# Decision guide: reaching content on a long page with the Claude browser toolset

In the Claude platform's beta Messages API, calls to the `browser` toolset are described by `BetaBrowserToolUseBlock`, a union of 31 block types. It includes blocks for navigate, `list_tabs`, `new_tab`, `switch_tab`, `close_tab`, `read_page`, `get_page_text` and `read_console`. When the goal is content on a long page, three actions are worth telling apart.

**Is the goal to read the words?** Use `get_page_text`. It returns the visible text content of the page as plain text and gives priority to article content. Articles, documentation and other text-heavy pages suit it.

**Is there a known element that should be on screen?** Use `scroll_to`. It brings an element into view, and its target is an element reference, meaning a `ref` string from an earlier `read_page` or `find` result.

**Should the view move in a direction from some position?** Use `scroll`. It acts at a viewport position, and its `target` must be a coordinate target, so an element reference does not fit this action. Its input type, `BetaBrowserScrollInput`, requires `target` and `scroll_direction`, and the direction is `"up"`, `"down"`, `"left"` or `"right"`. The fields `scroll_amount` and `tab_id` are optional. A minimal input therefore has only two fields:

```json
{
  "scroll_direction": "right",
  "target": { "type": "coordinate", "x": 200, "y": 500 }
}
```